**`prefix_binding_mismatch` entries in `input_transformations`**

A `prefix_binding_mismatch` entry in `input_transformations` signals a failed prefix check, the Claude API check that catches mid-conversation edits to `system`, `tools`, or earlier messages. Code that builds the `messages` array itself should look for these entries when migrating to Claude Fable 5.2. Run a session with the beta header below, set `thinking.block_binding.prefix_mismatch_behavior` to `"drop_block"`, log `input_transformations`, and fix every such entry.

```text
anthropic-beta: thinking-binding-controls-2026-08-01
```